**Worked example: reading the response from Retrieve a Vault**

A call to `GET /v1/vaults/{vault_id}`, a beta endpoint of the Claude API, returns a `BetaManagedAgentsVault` object. That object describes a vault, which Claude Managed Agents uses to store credentials for agents during sessions. Here is Anthropic's sample 200 response:

```json
{
  "id": "vlt_011CZkZDLs7fYzm1hXNPeRjv",
  "archived_at": null,
  "created_at": "2026-03-15T10:00:00Z",
  "display_name": "Example vault",
  "metadata": {
    "environment": "production"
  },
  "type": "vault",
  "updated_at": "2026-03-15T10:00:00Z"
}
```

*Which vault is this?* The `id` answers for a program: `vlt_011CZkZDLs7fYzm1hXNPeRjv`, an identifier that starts with `vlt_`. For a person, `display_name` gives a readable label, "Example vault".

*What kind of object is it?* The `type` field holds the string `"vault"`.

*What times does it record?* Both `created_at` and `updated_at` are timestamps, and in this sample they share the value `2026-03-15T10:00:00Z`. The field `archived_at` is present too, but its value here is `null`, so code that parses the response has to accept a null in that position.

*What extra information is attached?* The `metadata` field is an object of keys and values. This vault has one pair, with the key `environment` and the value `production`.

*Where are the credentials?* They are not in this sample. Its seven fields are `id`, `archived_at`, `created_at`, `display_name`, `metadata`, `type` and `updated_at`, and none of them shows a credential value.